Minutes after a warehouse-labeling app's AWS account was told to block models that store requests or responses, a trial call to one Claude model failed with a `ValidationException` about the retention mode. The developer is tempted to retry until it passes.

That trial call is a defined step in setting up zero data retention (ZDR) for end customers on Amazon Bedrock. Some models aren't found by the earlier `allowed_modes` check, which only the `bedrock-mantle` endpoint offers. Once the retention mode is `none`, send a test request to each of those models and act on the outcome:

- Amazon Bedrock answers: the account can use that model with ZDR.
- It returns a `ValidationException` about the retention mode: set the earlier mode again and contact your Anthropic account team.

The earlier mode is the one noted before the change; on `bedrock-runtime`, this command shows the current mode:

```bash
aws bedrock get-account-data-retention --region us-east-1
```